**Skills in Claude**

Skills are reusable instruction sets that teach Claude specialized workflows. A Skill consists of instructions, it can be used more than once, and its purpose is to show Claude how to carry out a particular kind of work. Skills differ from artifacts, which are the outputs a person creates with Claude, such as a document, a deck, a design, or a dashboard.